**Keeping a frequently used Claude project within reach**

For quick access to a project from the projects and chats list, which is visible when hovering over the left side of your Claude account, star it. With the project open, the star icon in the upper right corner does this. Alternatively, locate the project on the "Projects" page, open its "..." menu and choose "Star." It then appears in your starred items.